An external import in Claude Code is an `@path` import of a file outside your working directory, and its handling depends on which file contains it. In a `CLAUDE.md`, Claude Code asks you to approve external imports when an interactive terminal session starts. In an `AGENTS.md` read through the **Project instructions** setting (v2.1.277 or later), no prompt appears: the import loads only if you already approved external imports for this project.